The Setup & building group of Anthropic's Small Business plugin for Claude has five skills: smb-onboard, smb-router, brand-style, build-agent and build-connector. Users customize the plugin with short phrases. "Update my brand" puts their colors and logo on every page, from one link. "Automate this" turns a repeated task into a named skill. "Connect to my ERP" connects a tool that has no official connector.